A file such as `image.png` on local disk can be shown to Claude by placing its contents directly in the request. With the Claude API TypeScript SDK this takes two steps. First, encode the file as a string:

```typescript
import fs from "fs";

const imageData = fs.readFileSync("image.png").toString("base64");
```

Second, put that string in an image block within the user message's `content` array, together with the media type:

```typescript
{ type: "image", source: { type: "base64", media_type: "image/png", data: imageData } }
```

The source type for this embedded form is `"base64"`, and its other two fields are `media_type` and `data`.